**Got a working spawn script for `--on-work`? Self-hosted Claude Managed Agents, Docker, memory stores.**

`ant beta:worker poll --on-work` runs your script once for each claimed work item and supplies the item as JSON on stdin. It does not set `ANTHROPIC_WORK_SECRET`, the per-session credential that the worker in the container uses, including for memory stores. The script has to extract and export it:

```bash
#!/bin/bash
ANTHROPIC_WORK_SECRET="$(jq -r '.secret // empty')"
export ANTHROPIC_WORK_SECRET
exec docker run --rm \
  -e ANTHROPIC_SESSION_ID -e ANTHROPIC_WORK_ID -e ANTHROPIC_ENVIRONMENT_ID \
  -e ANTHROPIC_BASE_URL -e ANTHROPIC_WORK_SECRET \
  my-sdk-worker-image
```

The image's entrypoint should call `handle_item()` on an SDK `EnvironmentWorker` (Python, TypeScript or Go). Give the secret only to the sandbox serving that session and never log it. Don't forward `ANTHROPIC_ENVIRONMENT_KEY`, which grants access to every session in the environment.